SDK tracing, meaning the OpenTelemetry spans that the Anthropic SDK emits for its requests, depends on the platform and not on the model. Every Claude model works with it, so `claude-sonnet-5-6` is as traceable as `claude-haiku-4-5-20251001`. Platforms differ by API. All seven supported platforms list the Messages API. Managed Agents is listed on only three of them: the Claude API, Claude Platform on AWS, and Claude Models on Google Cloud (Anthropic managed).